Activity Feed retention in the Compliance API is 6 years, and that period applies to Security posture attestation activities, the records of people attesting to, changing or clearing a statement about a control in claude.ai. Deleting the organization does not remove those activities from the feed. Deletion does affect access: the organization's own keys stop working once the organization is deleted, so they can no longer be used to read the activities that remain.